**I'm new to browser use and got `invalid_request_error` with no reply from the model at all. Where do I start looking?**

That error comes from validation, which the Claude API performs before Claude runs. For the browser use tool, it checks the `browser_toolset_20260801` entry in `tools` and every member `tool_use` and `tool_result` block in the conversation. Members are the toolset's individual tools, such as `navigate` and `screenshot`. Since the whole conversation is checked, a malformed block from an earlier turn can fail the request just as the newest one can.

Check the `model` value as well: a model that doesn't support `browser_toolset_20260801` produces the same error. Supported models include `claude-opus-5-6`, `claude-sonnet-5-6`, `claude-haiku-5-5` and `claude-opus-4-8`.